**Q: Routing in minutes, actuals in hours, same part and operation. The conversion is exact, so why does data-consolidate leave them different?**

Leaving them different is deliberate. When a routing and the operation actuals for the same part and operation carry different time units, the data-consolidate skill in Claude for Manufacturing flags both rows and names both units. The consolidated dataset keeps each value exactly as its source system wrote it.

The skill acknowledges that minutes to hours is an exact factor and still does not apply it to the dataset. Its reason is that the flag exists so a person sees two units, and "a silently harmonized column hides that the sources disagreed."